**Q: I always thought p90 meant "90% of requests are this slow". Is that how to read it when timing Claude API tasks?**

It's the other way around. A latency percentile selects which requests you are measuring, and p90 points at the slowest 1 in 10. The three choices used when optimizing a Claude application are:

- **p50**, the median or typical request: it sits in the middle, with half the requests faster and half slower.
- **p90**, the slow requests: the slowest 1 in 10.
- **p99**, the slowest requests: the slowest 1 in 100.

Higher percentiles look further into the slow tail. Keep in mind that p99 needs many tasks to measure reliably.